A marketing agency connects Claude to one analytics account per client, adding each login from a script. The script has added 93 so far, and the next attempt fails with a `400`. The developer expected room for seven more.

In the Claude Tag API, a beta for Claude Enterprise organizations only, you can add credentials until a Bundle holds 100. The count includes any that people added, and here teammates had already added seven. Once the Bundle is full, adding another returns `400` with `credential_limit_exceeded`.

To see the real total, the script can page through `GET /v1/organizations/claude_tag/bundles/{bundle_id}/credentials`. Unused entries can be removed with `DELETE /v1/organizations/claude_tag/bundles/{bundle_id}/credentials/{credential_id}`. Those with `read_only` set to `true` are the exception, because people delete them in claude.ai.